Samir in finance wants a firm monthly ceiling on Claude spending, a separate allowance for the data team and a tighter one for an intern. His company has just moved from Claude Console to Claude Enterprise.

Claude Enterprise spend limits work at three cascading levels, all set by the Primary Owner or an Owner, so Samir passes his figures to one of them. The Organization limit is the maximum monthly spend across all seats and usage. Group limits apply to RBAC (role-based access control) groups and are set under the "By group" tab. Individual limits are set in the Spending defaults section under the "By member" tab. A user can never exceed the organization limits. Claude Console is arranged differently, with organization and workspace limits plus per-developer limits in Claude Code workspaces.